Five demand letters arrived at an online marketplace this month, and the lone in-house IP attorney has to decide which deserve her attention first. She wants a quick, consistent label for how strong each claim looks.

Receive mode of the cease-desist skill in Anthropic's claude-for-legal ip-legal plugin supplies one. After the section on the recipient's exposure, the triage memo gives the incoming cease-and-desist claim one of four ratings: substantial, debatable, weak or frivolous. The template line reads:

```markdown
**Triage rating:** [substantial / debatable / weak / frivolous] — *structured read for routing, not a merit opinion; `[SME VERIFY]`*
```

The rating helps route the matter and is not an opinion on the merits. The `[SME VERIFY]` tag marks it for checking by a subject-matter expert; the formal merit opinion stays with counsel.